**Code review: a Python handler for Claude's code execution results**

The change under review processes Claude API responses from requests that declare both the code execution tool (Claude's sandboxed container) and `web_search_20260318`. It also saves the files Claude produces.

**Comment 1: unsafe write.**

```python
with open(filename, "wb") as f:
    f.write(data)
```

A downloaded file's name goes straight to `open()`. A name containing directory segments could place the file anywhere the process can write, which is a path traversal attack. Always strip it with `os.path.basename()` (Node code would use `path.basename()`) and write into a dedicated output directory:

```python
import os

target = os.path.join("outputs", os.path.basename(filename))
with open(target, "wb") as f:
    f.write(data)
```

**Comment 2: failures counted as successes.** The handler reports success whenever a `bash_code_execution_tool_result` block exists. The block only delivers the execution output; success or failure is indicated by `return_code`, so please check it. File operations report separately, in `text_editor_code_execution_tool_result` blocks, which the handler currently drops.

**Comment 3: a missing block type.** Nothing handles `code_execution_tool_result`. Since `web_search_20260209`, web search lists code execution in its `allowed_callers` by default, and a tool doing so makes this block of code output possible. Our search version is newer than that date, so we should expect it.

**Comment 4: assuming `stdout`.** When you add that branch, avoid reading `stdout` unconditionally. An `encrypted_code_execution_result` nested in the block supplies `encrypted_stdout` in its place.